A speechwriting app handles cut-off drafts by pasting the partial text into a new prompt and asking Claude to carry on. A teammate's research module has its own code for paused turns, copied from another feature's guide.

Resumable Messages on Claude Platform covers both cases. A stopped response can return a resumption token, which a later request sends to continue the turn. The app enables the feature with the beta header `resumption-2026-10-08`.

Once a request enables Resumable Messages, its rules replace the steps that other features' guides give for the same stop, so the teammate's copied code needs to follow the new rules on those requests. The feature is in beta. It is provided under the customer's agreement with Anthropic, such as the Commercial Terms of Service, and under the Beta Services section of the Service Specific Terms.